Reasoning about complex biological data and turning it into scientific insight is work that Anthropic's frontier models speed up, according to one company quoted on Anthropic's life sciences page. That company is itself an AI developer, building systems meant to model the living world. Its name is EvolutionaryScale, and the claim about acceleration is its own.